**Q: I don't want a CA private key sitting in my Claude Enterprise MCP tunnel deployment. Is that possible?**

It is, with the option called "your own server certificate." The tunnel stack's proxy, `mcp-proxy`, needs a server certificate from a certificate authority (CA) that the tunnel trusts, and there are three ways to provide one. You take the first that fits, and this option heads the list. It's meant for cases where the CA key must stay out of the deployment, whereas the other two options (your own CA and a setup token) both place the key there.

The cost is extra work: you create a dedicated CA, and you issue and renew the certificate yourself. Tell the Owner that no setup token is needed.